**Why Claude's file tools cannot edit a folder in Claude Desktop's Code**

When Claude's file tools in Code are refused permission to change a folder, the folder's `mode` is worth checking. Claude Desktop v18.19841.1 (2026-12-01) started rejecting such changes for folders marked `ro`, provided Claude Code managed settings are present on the computer or on the Linux or macOS SSH host. An administrator who wants Claude to edit the folder switches that value from `ro` to `rw`. The `mode` is set on the folder in the `allowedWorkspaceFolders` configuration key.